Priya runs marketing for a regional furniture retailer. She wants help with both ordinary search performance and how her company shows up in AI-generated answers, and she would rather add one package to Claude than collect separate tools for each job.

One option is SEO Toolkit & AI Visibility - Automations.app, a plugin listed in the Claude marketplace on claude.com. According to its listing, the plugin provides 120 SEO, AEO and GEO skills. The listing groups their purpose into four areas: search measurement, technical SEO, content and AI visibility. That range covers both halves of Priya's question.

To get it, she opens the listing at https://claude.com/marketplace/plugins/seo-toolkit-ai-visibility-automations-app and selects "Add to Claude", which opens in a new tab. The "What's included" list there names skills such as `ai-crawler-policy-matrix` and `ai-answer-fact-drift-review`, each with the inputs it takes.